**Q: We suddenly get a 403 with `environment_create_disabled` when creating an environment through the Claude API. Does that mean all our existing environments are dead too?**

No, the environments you already have still work. When the beta Create Environment endpoint (`POST /v1/environments`) answers with HTTP status 403 and the body's `error.details.error_code` is `environment_create_disabled`, it means Anthropic has turned off creating environments for your organization. The restriction covers making new ones.

The code describes a setting on your organization and not a mistake in your JSON body, so editing `name`, `config` or `description` does not address the cause. In client code, match on both the 403 status and the `environment_create_disabled` value in `error.details.error_code`, and keep using your existing environments by their `env_` IDs.